**Decision guide: switching TRES platforms on and off**

This guide follows the tres-settings-management skill from the TRES Finance plugin for Claude Code. A platform here is a blockchain or exchange whose data TRES collects during commits, its automatic data processing.

**Do you only need to know what is off?** Run the quick check:

```graphql
query { admin { disabledPlatforms } }
```

It lists the platforms whose collection is fully disabled. The `admin` query is also where `orgName` (the display name of the organization) and `auth0Connections` (the SSO login methods available) are found, alongside `organizationSettings`.

**Is the change a plain enable or disable?** Choose `setPlatformCollectionStatus`. The skill explicitly steers this case away from `setPlatformSettings`.

**Which value should `enabled` take?** With `true`, the platform is collected in commits, which corresponds to FULL. With `false`, it is skipped entirely, which corresponds to SKIP_ALL.

**Are several platforms involved?** Put them in one request, since bulk operations are supported. After the user approves, the call looks like this and answers with `success`:

```graphql
mutation {
  setPlatformCollectionStatus(
    platformCollectionStatuses: [
      { platform: ARBITRUM, enabled: true }
      { platform: POLYGON, enabled: false }
    ]
  ) {
    success
  }
}
```

**Is a chain family being mistaken for a platform?** An internal account's `parentPlatform` is the top-level family, and the value `ethereum` spans Ethereum, Arbitrum, Polygon and more. Platform-specific settings can still differ: a single wallet address under `ethereum` may be configured separately for each L2.